A topologist plans to email the finished write-up to a coauthor abroad, as a single attachment. She is concerned that it may lean on scratch files the coauthor will never see.

The siege skill of the math-proof plugin runs a stand-alone check for this after the finalize judge writes the final `DIR/proof.md` (DIR is the run directory). It greps proof.md for references to run files, such as query names, `.answer.md` files, summary.md, ledger.md, notes.md or index.md, because a referee reads proof.md alone and cannot open them. No output means the file is clean. If grep finds matches, the finalize judge is launched once more, shown at most ten of them, and told to write every argument out in full inside proof.md. The skill notes "standalone-check: resent" in state.md and accepts whatever that launch leaves. The check is not repeated.